An application can learn a Claude user's name and email address, with that user's approval, without ever handling the user's Claude credentials. The user signs up or signs in with an existing Claude account, starting either on the developer's app or website or from the developer's connector inside Claude. The Claude Platform feature that provides this is Sign in with Claude, which is in beta.